Only a location was filled in. The developer of a stadium concession-forecast tool set that one Google Cloud value while experimenting and assumed the `ant` CLI would keep using the active profile until a project and workspace were added too.

One value is enough. The `ant` settings for Claude Models on Google Cloud (Anthropic managed) are the project, the workspace ID and the location, set with `--google-cloud-*` flags or `ANTHROPIC_GOOGLE_CLOUD_*` variables. The CLI uses them when any one is set, and it then gets its credential from Google Application Default Credentials.

Their rank explains the switch: they come before the active profile (the configuration file resolved from `<config_dir>/active_config`) and after the Workload Identity Federation environment variables. To return to the active profile, the developer unsets the stray `ANTHROPIC_GOOGLE_CLOUD_*` variable and drops any `--google-cloud-*` flag.